**Deno has its own `createHttpClient`. Can the Anthropic SDK use a client made that way?**

*I'd like my Claude API calls to pass through a debugging proxy on port 8888, and I already know Deno's HTTP client accepts a proxy.*

Yes, that's exactly how proxying works for the Anthropic TypeScript SDK on Deno (v1.28.0 or higher is supported). Import the SDK with the `npm:` prefix, create the HTTP client with the proxy URL, and place it under the `client` key of `fetchOptions`, the option that adds runtime-specific settings to requests:

```typescript
import Anthropic from "npm:@anthropic-ai/sdk";

const httpClient = Deno.createHttpClient({ proxy: { url: "http://localhost:8888" } });
const client = new Anthropic({ fetchOptions: { client: httpClient } });
```

Notice the shape: the address is nested as `proxy: { url: ... }` in the Deno call.